# How to add a domain and route its sign-in in the parent organization console

Centralized management, in beta on Claude Enterprise plans, gives a parent organization (your company) a console at admin.claude.com for settings shared by its child organizations (the individual Claude organizations under it). Email domains are verified once, on the Domains page, and every child organization shares them. Parent owners and admins do the work below.

**1. Check the identity provider.** Open the Identity providers page, where each SSO and SCIM configuration appears with its sign-in status, directory sync status, and domains. Inside a configuration, "Manage SSO" opens the setup portal for reviewing or changing the SAML or OIDC connection. Below that, you choose who can sign in with this provider and whether it is shown on the sign-in page.

**2. Add the domain.** On the Domains page, select "Add domain" and verify it. A verified domain can belong to only one parent organization.

**3. Route it.** Select the pencil icon in the SSO sign-in at column. Select every identity provider the domain should use, and clear any it should stop using. Routing one domain to several providers is called a split domain. A domain left with no identity provider has no SSO sign-in.

**4. Save.** Select "Save". The new routing applies to sign-in as soon as you save.

**5. Force SSO if you want it.** Turn on Require SSO for Claude and Require SSO for Console to force SSO for the domain's users. Both settings apply per domain, and you can change them on the Domains page or in the Domains section of the identity provider's configuration.